`session expired for trusted-device check` is a message from Remote Control, the Claude Code feature that connects claude.ai/code or the Claude mobile app to a session on your machine. It means your sign-in is more than 18 hours old. There are two ways to clear it. You can run `/login` in Claude Code, or you can confirm with Face ID, Touch ID, Windows Hello, or a passkey when claude.ai or the mobile app prompts you.